**App tools and non-HTML hosts in MCP Apps: same stage of development?**

No. The MCP Apps Working Group charter (initial version 2026-05-21) gives them different statuses.

Experimenting with the app tools interaction model, which the charter labels the WebMCP approach, is In Progress, and @ochafik (Olivier Chafik) champions it. Addressing dynamic resource content and non-HTML hosts is only at Draft status, with @liady (Liad Yosef) and @idosal (Ido Salomon) as champions.

Keep in mind that the app tools item is described as an experiment, and neither item has a target date. Both belong to MCP Apps, the official Model Context Protocol extension for interactive user interfaces.